**Q: My worker crashed mid-deploy and came back up. The deploy call still has no result in the session. Do I simply run it again?**

Not if you already started it. After reconnecting to a Claude Managed Agents session with async tools (beta, header `managed-agents-2026-04-01`), compare the calls that remain pending with your own record of the calls that you started. A call in that record must not be started a second time.

What you send depends on the state of the work. If the work survived, send the call's result once you have it. If the crash lost the work, send an error result that says the outcome is unknown, such as a `user.custom_tool_result` with `is_error` set to `true` and text explaining that the deploy may or may not have completed.